Two tools with skills in their names, one for listing and one for loading, sit in the tool list of a Claude marketplace plugin built for FP&A (financial planning and analysis) and finance teams. The listing tool is called `abacum_list_skills`, and the loading tool is called `abacum_load_skill`. Both are part of the Abacum plugin for Claude.